The MCP tool `create_pull_request` opens a pull request for an agent in Claude Managed Agents (beta), and it is available only when the agent has GitHub MCP server access alongside its mounted `github_repository` resource. It is the last of three steps. First the agent edits files in the cloned repo, next it pushes a branch with `git` through the `bash` tool, and finally it calls `create_pull_request` to produce the PR.